Among its rules, the On-Call Kit's deploy-rollout triage reference, published by Anthropic, states: "An e2e test must enter the pipeline at the same door production traffic does." Here e2e means end-to-end. A test that injects a payload downstream of the sender never exercises the sender, so it proves nothing about that component. Where the real sender can't be triggered, the reference says to write that down as a known coverage gap and not as a green checkmark.